Access to a cluster that has been configured for kubectl comes before Claude can manage Kubernetes resources through a marketplace plugin; minikube, Rancher Desktop and GKE are given as examples. The machine also needs the kubectl command-line tool installed and reachable in the PATH, along with a valid kubeconfig file whose contexts are configured. Having Helm v3 installed in the PATH is optional rather than required. These are the prerequisites stated for the Kubernetes MCP Server on claude.com.